**Q: Executor barely touches the advisor tool. Will a system prompt fix that?**

It might, so try it and measure. When the executor (the Claude model running the loop) rarely calls the advisor tool, which is in beta, you can add a system prompt that asks for consultations. Anthropic suggests such prompts in its guidance on prompting for coding and agent tasks.

Then measure the consult rate again rather than assuming the prompt worked. On 20 SWE-bench Pro problems, Anthropic's suggested prompt made no clear difference for Claude Sonnet 5.5. If you also lowered the executor's effort recently, restore it, because lower effort can collapse the consult rate.